`"defer_loading": True` turns a regular tool dictionary in the Anthropic Python SDK into a deferred tool, one that the tool search tool loads only after a Claude 4.5 or later model discovers it. The key sits at the top level of the dictionary, beside `name`, `description` and `input_schema`, and not inside the schema. Everything else about the definition is unchanged.

```python
{
    "name": "get_weather",
    "description": "Get the weather at a specific location",
    "input_schema": {
        "type": "object",
        "properties": {"location": {"type": "string"}},
        "required": ["location"],
    },
    "defer_loading": True,
}
```